**Tool-agnostic plugins in knowledge-work-plugins**

The `CONNECTORS.md` file of the Data Analyst plugin, in the anthropics/knowledge-work-plugins GitHub repository, describes plugins as "tool-agnostic." By this it means that they describe workflows in terms of categories, such as data warehouse, notebook and product analytics, rather than specific products. The plugin does ship a configuration file, `.mcp.json`, that pre-configures specific MCP servers. Those servers are not the only ones allowed: according to `CONNECTORS.md`, any MCP server in the relevant category works.